A technical writer is drawing a diagram for her company's internal wiki. Colleagues use Claude through an app on their laptops that IT connected to the company's own AWS setup, and she has to show where the questions they type and the answers they receive travel.

That setup is Claude Desktop on Amazon Bedrock. In Anthropic's on-demand webinar "Enterprise Transformation with Claude on AWS: Paths to Production", it is described as the desktop app pointed at a company's own Bedrock, "so prompts and outputs stay inside your AWS boundary." Prompts are what people send to Claude, and outputs are what Claude returns.

Her diagram shows the Claude desktop app connected to the company's own Amazon Bedrock, with a label stating that prompts and outputs stay inside the company's AWS boundary. The reason they stay there is the app's destination: the company's own Bedrock.